When a spreadsheet task depends on information from outside the workbook, such as context from S&P Global, LSEG, or Daloopa, a connector brings that context in. When the task follows a reusable recipe, an enabled Skill is applied automatically during the work. Both mechanisms are part of Claude for Excel, Anthropic's Excel add-in for people on the Pro, Max, Team, and Enterprise plans.